**Can users choose between our cloud provider and Claude Enterprise?**

*I'd rather not cut over all at once. Can Claude Desktop offer both at sign-in?*

Yes. Keep your cloud provider keys and `deploymentOrganizationUuid`, and place them in the same `HKEY_LOCAL_MACHINE` policy or configuration profile as `importThirdPartyHistoryIntoOrgUUID`, since Claude reads a single policy location on Windows.

Confirm that neither the policy, the profile nor your bootstrap server sets `disableDeploymentModeChooser`, and that `deploymentMode` is unset or `any`. The welcome screen then shows **Or sign in with Claude.ai**.

Your cloud provider settings remain in force whenever a user works with the cloud provider. Be aware that both modes use some of the same folders on the computer.